**Where does CoDesign keep its information on canvas types, like Instagram stories versus YouTube thumbnails?**

In the formats skill. Within the CoDesign plugin, listed in the Claude marketplace, formats is the canvas-format reference for CoDesign designs, and it is organized as one file per screen or print format. The formats named in its description include `ig-post`, `ig-square`, `ig-story`, `tiktok`, `yt-shorts`, `widescreen`, `linkedin-post`, `x-post`, `youtube-thumbnail`, `deck` and `poster`. The two cases in the question correspond to `ig-story` and `youtube-thumbnail`, each of which has its own file.